**Why are `model`, `workspace_id` and the rest null in my Messages usage report?**

Result items from the legacy Get Messages Usage Report endpoint (`GET /v1/organizations/usage_report/messages`) carry nine dimension fields: `account_id`, `api_key_id`, `context_window`, `inference_geo`, `model`, `service_account_id`, `service_tier`, `speed` and `workspace_id`. Each is `null` unless you name it in the `group_by[]` query parameter. Populated values look like `"0-200k"` for `context_window`, `"global"` for `inference_geo`, `"claude-opus-5-5"` for `model`, and `"standard"` for both `service_tier` and `speed`.

Some fields can stay `null` despite grouping: `workspace_id` for the default workspace, `api_key_id` when no API key was used (Claude Console usage, most Claude Managed Agents sessions), and `account_id` or `service_account_id` when no such account made the request. New integrations should use `GET /v1/organizations/analytics/usage` in the Usage and Cost Analytics API.